**A colleague mentioned `renew_before` and `ca_file`, but the sample `oauth_exchange` block has neither. Are they real self-hosted Claude Managed Agents settings?**

Yes, both exist. The basic block for the `oauth_exchange` credential supplier, which gets short-lived tokens for a model gateway, shows only `assertion` (`url` and `auth`) and `exchange` (`token_url` and `grant_type`). More settings are available, and `renew_before` and `ca_file` are two of them.

You'll find them in the Configuration reference for self-hosted Claude Managed Agents. Two tables there are relevant: one lists the model gateway settings, and the other lists the short-lived token settings. Look the names up in those tables before you add them to the server's settings file.